To switch on context editing from TypeScript, opt in to its beta when creating the message. Build a client with `new Anthropic()` from the Anthropic TypeScript SDK, then send the request through the client's `beta` property, where most beta Claude API features live. The example below calls `claude-opus-5-6` with a single user message and a `max_tokens` of 1024.

```typescript
const client = new Anthropic();
const response = await client.beta.messages.create({
  model: "claude-opus-5-6",
  max_tokens: 1024,
  messages: [{ role: "user", content: "Hello, Claude" }],
  betas: ["context-management-2025-06-27"]
});
```

The header value that context editing needs in `betas` is `context-management-2025-06-27`, which is named for context management.